A bookkeeper who writes small Python scripts asked Claude, through the API, to build a monthly expense workbook. The call succeeded, but no spreadsheet appeared on her laptop, and she wondered where it had gone.

The Claude Skills Cookbook (`skills/README.md` in the anthropics/claude-cookbooks repository) explains the gap. Skills are packages of instructions, executable code and resources that give Claude specialized abilities. When they produce an Excel, PowerPoint or PDF document, the response carries `file_id` attributes, and the developer must use the Files API to download the file itself. The cookbook lays out four stages. The skill creates files during code execution. The response then includes a `file_id` for each file created. The Files API downloads the actual content, and finally the developer saves it locally or processes it as needed. The bookkeeper had stopped after the second stage.